**Q: I'd like to print Claude's text live and still have the complete message at the end. I've been assuming I must stitch the stream events together by hand in Python. True?**

The Anthropic Python SDK can do that for you. Its streaming helper, `client.messages.stream(...)`, is a context manager that provides accumulation, SDK-specific events, the accumulated text and the final message. With the asynchronous client:

```python
import asyncio
from anthropic import AsyncAnthropic

client = AsyncAnthropic()


async def main() -> None:
    async with client.messages.stream(
        max_tokens=1024,
        messages=[{"role": "user", "content": "Say hello there!"}],
        model="claude-opus-5-6",
    ) as stream:
        async for text in stream.text_stream:
            print(text, end="", flush=True)
        print()

        message = await stream.get_final_message()
        print(message.to_json())


asyncio.run(main())
```

`stream.text_stream` yields the text for live printing, `get_final_message()` returns the built-up message, and `to_json()` turns it into JSON.